A two-person studio is moving its brewery batch-tracking assistant to Claude Sonnet 5.5, and the partners disagree about how much code to review. One wants to run an automated search and stop there. The other wants to skip tooling and read.

Claude Sonnet 5.5 has preserved thinking on the Claude API: each `thinking` block's `signature` records the system prompt, tools and earlier messages, so rewriting anything already sent drops later reasoning or fails the request. The code review in the preserved thinking migration has two parts. The regex scan, `prefix_diff.py --scan`, is optional. The manual read is mandatory and covers prompt assembly, tool declaration, history management, injection, modes, tools listed in the prompt, persistence and resume, thinking handling, and sessions. The second partner's plan is therefore allowed and the first's is not. The manual read happens whether the scan prints many leads or none.